While reviewing a teammate's cleanup script, Goran spots two lines that look like typos. One begins with `claude plugins`, in the plural, and another uses `claude plugin remove` where he expected the word "uninstall". He is about to request changes.

Neither line is a mistake, because the Claude Code CLI accepts both spellings as aliases, meaning alternate names for the same command. `claude plugins` is an alias of `claude plugin`, and `claude plugin remove` is an alias of `claude plugin uninstall`. The script can stay as written. Some other plausible-looking spellings do fail: `claude plugin add <source>` returns `error: unknown command 'add'`, and the real commands there are `claude plugin marketplace add <source>` for a marketplace (a catalog of plugins) and `claude plugin install <plugin>@<marketplace>` for a plugin. Goran approves the two lines.